**Turning Ruby logic into a tool for Claude**

Making a piece of Ruby logic available to Claude as a tool takes a description, a definition of its arguments, and the code to run. In the Anthropic Ruby SDK these map to `doc`, `input_schema` and `call`, all written inside a subclass of `Anthropic::BaseTool`. The schema cannot be skipped: every tool has to name its `Anthropic::BaseModel` subclass through `input_schema`.

```ruby
class CalculatorInput < Anthropic::BaseModel
  required :lhs, Float
  required :rhs, Float
  required :operator, Anthropic::InputSchema::EnumOf[:+, :-, :*, :/]
end

class Calculator < Anthropic::BaseTool
  doc "i am a calculator and i am good at math"
  input_schema CalculatorInput

  def call(expr)
    expr.lhs.public_send(expr.operator, expr.rhs)
  end
end
```